An organization that wants to roll Claude out across many teams, with stronger security and compliance controls than the Team plan provides, is the intended customer for the Claude Enterprise plan. Choosing Enterprise doesn't mean giving up Team features, since the full Team feature set carries over and the extra security and compliance capabilities come on top of it.